**What actually happens when the spending cap is hit?**

Just getting started with Claude Managed Agents. Does the session die? And what does a budget on a deployment add?

**Answer:** The session pauses, and so does each of its threads. Requests in progress can still complete and their tool calls still run, so spend can pass the cap.

A deployment budget is that same cap, applied individually to each session the deployment starts. If the deployment launches three sessions, each one gets the cap separately.

A budget in Managed Agents (beta) controls money only. Until the cap is reached, it places no limit on the actions the agent takes, so you need other controls, such as tool restrictions and approvals, to constrain behavior.